**`session.status_idle` and `session.status_terminated` in a stream loop**

These two Claude Managed Agents status events control when a Python stream loop (beta sessions API) stops. `session.status_terminated` always ends it. `session.status_idle` ends it only if `event.stop_reason.type` is something other than `"requires_action"`, since that value means the session is waiting on the client and streaming must continue.

```python
with client.beta.sessions.events.stream(session_id=session.id) as stream:
    for event in stream:
        if event.type == "session.status_idle":
            if event.stop_reason.type != "requires_action":
                break
        elif event.type == "session.status_terminated":
            break
```